**`permissions.blockWritesOutsideWorkingDirectories` isn't in any of your settings files**

`permissions.blockWritesOutsideWorkingDirectories`, which blocks file writes outside a Claude Code session's working directories, can be active without appearing in your settings files. It can come from `--settings` or from a host application. Claude Code also refuses these writes while it can't read `permissions` in your managed settings. In these cases, ask whoever launches or manages the session.